**Which KMS key and IAM role a config points to**

To see the AWS KMS key behind a CMEK external key config in the Claude API, read `kms_arn`, which holds the key's ARN. The IAM role ARN, for instance `arn:aws:iam::111122223333:role/anthropic-cmek`, is in `role_arn`, and the AWS region, such as `"us-east-1"`, is in `region`. A `type` of `"aws"` accompanies them. In the sample response of the beta Get External Key endpoint, all four are grouped in the object named `provider_config`.